**Q: Why does the math-olympiad skill hide the solver's reasoning from whoever checks the proof? Wouldn't more context help the checker?**

The skill's position is that this particular context hurts. In the math-olympiad plugin from the anthropics/claude-plugins-official repository, step 3 of the workflow is "Clean the solution", and it is labeled "context isolation — the #1 lever". The skill's argument is that a solver's thinking trace biases a verifier toward agreement. A long chain of reasoning reads as supporting evidence even when the conclusion it reaches is wrong. A verifier, here, is a separate agent whose task is to find errors in a candidate proof. Context isolation means keeping the solver's working away from that agent, and the skill does this cleaning before any verification starts.